The header `anthropic-workspace-id` carries a workspace ID, a value of the form `wrkspc_...`. It applies when the Claude API key in use is not scoped to one workspace, and it tells the API which workspace is meant. The Anthropic Python SDK takes it as an entry in the `default_headers` dictionary at client construction.

```python
import anthropic

client = anthropic.Anthropic(
    default_headers={"anthropic-workspace-id": "wrkspc_..."}
)
```